`mcpFileUploadsEnabled` is a Claude Desktop managed configuration key whose scope grew in v20.10192.0, released on 2026-12-29. From that version, a value of `true` also let Claude do two more things with files: attach them to Gmail messages and save them to Google Drive. These abilities came in addition to what the key already allowed, and no new key was added for them.